Section 4 of `templates/RULEBOOK.md`, the translation rulebook template in Anthropic's Claude Code Migration Kit (repository anthropics/code-migration-kit-with-claude-code), is titled "Naming and output paths." It opens by stating that done-ness, meaning whether a piece of translation work is finished, is detected by output files existing on disk. Because of this, its naming and path rules are what make a whole migration run resumable. The template says plainly of these rules, "They are not style preferences."